**Calling an existing service from a Java tool**

Tools may depend on something the program has already built, such as a database client or an API wrapper. With the Claude Java SDK's beta tool runner, which runs tools on Claude's calls, the tool's code can refer to such an instance directly. The reason is that this code is a lambda, passed after the input class to `BetaRunnableTool.of`. In the snippet, `WeatherService` is your own class and `GetWeather` is the tool's input class.

```java
WeatherService weatherService = new WeatherService();

BetaRunnableTool getWeather = BetaRunnableTool.of(
    GetWeather.class,
    input -> BetaToolResultBlockParam.Content.ofString(
        weatherService.currentWeather(input.location, input.unit)));
```